Uploading past materials is a practice that Claude Academy's "AI Fluency for K-12 Educators" course advises for teachers who create instructional content with AI. The course names three kinds of material worth uploading: unit plans, rubrics and strong examples. These help the AI match two qualities of the teacher's own work, namely the teacher's voice and the teacher's rigor.